**Allowing one domain and adding one SSH connection for Claude Desktop on Linux**

Suppose Linux users of Claude Desktop should be able to reach hosts under `dev.example.com` and should find a ready-made connection called "Build server". That takes two keys: an `sshHostAllowlist` holding a wildcard entry for the domain, and an `sshConfigs` array holding one object with `id`, `name` and `sshHost`.

```json
{"sshHostAllowlist": ["*.dev.example.com"], "sshConfigs": [{"id": "build01", "name": "Build server", "sshHost": "build01.dev.example.com"}]}
```

Both go alongside the existing settings in the Linux configuration file for Claude Desktop, which is `/etc/claude-desktop/managed-settings.json`.